Whether Gmail or Microsoft 365 is connected in a given session has one test under the instructions of Anthropic's Claude for Financial Advisors plugin: Claude is to look for that email system's tools. Being named among the plugin's email examples supports neither answer, so Claude is told not to call a system connected on that basis and not to call it unconnected on that basis either. The rule is written into the list itself, the file `partials/connectors/email-examples.md`, which covers which email systems exist and never their connection state.